**Q: Does Adspirer Search Ads see my GA4 data?**

Only if you connect it. The Adspirer Search Ads plugin for Claude can read Google Analytics 4, and it can also read Search Console and Tag Manager, but access to all three depends on the user connecting them. The plugin's listing describes this access with the word "read". These three tools come in addition to the plugin's main job, which is running Google Ads and Microsoft Advertising search campaigns from Claude through Adspirer's hosted Search Ads MCP server.